**"tool_use ids were found without tool_result blocks" in a mixed tool turn**

*My agent uses web fetch and several custom tools on the Claude API. After a turn that called both kinds, I get the error below. What triggers it?*

```text
`tool_use` ids were found without `tool_result` blocks immediately after: toolu_01PjgRJLbXrXEMZwDNYLnBqk. Each `tool_use` block must have a corresponding `tool_result` block in the next message.
```

This is the client tool error, about tools your code executes. Three mistakes in the follow-up user message cause it:

- Other content sits before the results.
- Only some of the client `tool_use` IDs are answered.
- The message has no `tool_result` blocks at all.

Such a request fails earlier than the check for an unresolved server tool call. Send exactly one `tool_result` for every client `tool_use` block, with nothing else in the message.